**New to this, sorry if it's obvious. I've connected some apps to Claude. Can my sheet keep pulling fresh numbers from them so I never have to update it?**

It can't. A sheet in Claude Sheets, the spreadsheet built into Claude that is now in beta, is unable to pull live data from connected apps, so connecting an app doesn't give the cells a live feed. To get numbers into a sheet, import a CSV file, import from Google Sheets, or import from Excel. Pasting from Excel or Google Sheets works as well. You can also give Claude the numbers you already have, so that it builds the sheet from your own data.